**Q: I exported my Admin API key under an admin-specific variable name I made up, and `anthropic.Anthropic()` ignores it when I list rate limits. What am I missing?**

For Rate Limits API calls, the Anthropic SDK's default client reads the Admin API key from `ANTHROPIC_API_KEY`, and the CLI reads that same environment variable. Put the Admin API key there, and this Python works with no arguments to the constructor:

```python
client = anthropic.Anthropic()

rate_limits = client.organization.rate_limits.list()
```

Watch what the variable currently holds. If it contains a key scoped to a single workspace, such as a workspace key, the call won't work, because the Rate Limits API is part of the Admin API and requires Admin API credentials.